**Comparing the tool groups of the Control Plane plugin**

The Claude marketplace listing for Control Plane says that a user describes an app and Claude writes, builds, and deploys it to a live HTTPS URL, or builds one from the user's GitHub or GitLab repository. The plugin's listed tools can be sorted into three groups by purpose.

| Group | Tools included |
|---|---|
| Creating, deploying, and deleting resources | `add_database`, `build_image`, `create_app_files_upload_link`, `create_domain`, `create_gvc`, `create_workload`, `delete_resource`, `deploy_app`, `deploy_sandbox` |
| Access and security | `allow_workload_access`, `create_identity`, `create_policy`, `create_secret` |
| Inspecting, diagnosing, and exporting | `browse_templates`, `diagnose_workload`, `export_terraform`, `get_app_files`, `get_command`, `get_cpln_skill`, `get_image_build`, `get_installed_template`, `get_pricing`, `get_repository_files`, `get_resource` |

The names differ by group in a way that helps with recall. Tools in the first group start with action verbs such as add, build, create, delete, and deploy. The second group mixes three `create_` names with one that starts with `allow_`. In the third group, eight of the eleven names start with `get_`, and the remaining three start with browse, diagnose, and export.

Some names echo one another across groups. `build_image` in the first group shares its words with `get_image_build` in the third, and `create_app_files_upload_link` shares "app files" with `get_app_files`. Within the third group, templates appear twice, in `browse_templates` and `get_installed_template`, while `get_repository_files` carries the word "repository", which the listing also uses for the GitHub or GitLab starting point.